**Q: four workers finish fast, the fifth crawls, and my whole Claude Fable 5 run just sits there. fix?**

Your orchestrator, the agent that assigns the work, is blocking until each subagent (worker agent) returns. With Claude Fable 5, prefer asynchronous communication between the orchestrator and its subagents, so that neither side has to stand still waiting for a return.

Look at how long the workers live, too. Long-lived subagents that keep their context across subtasks avoid bottlenecking the run on the slowest subagent. They also save time and cost through cache reads, where context that has already been processed is read back from the cache. Instead of discarding the four fast workers, keep them alive and give them the next subtasks while the fifth finishes.